Checking from a terminal which certificates a tunnel has registered takes one request to `api.anthropic.com`. Put the tunnel's `tnl_...` ID in `TUNNEL_ID` and an API key in `ANTHROPIC_API_KEY`, then send the version, beta and Bearer authorization headers with curl as shown. This calls the Claude API's List Tunnel Certificates endpoint, part of the research-preview Tunnels API, which can change with no deprecation period.

```bash
curl https://api.anthropic.com/v1/tunnels/$TUNNEL_ID/certificates \
    -H 'anthropic-version: 2026-10-21' \
    -H 'anthropic-beta: mcp-tunnels-2026-06-22' \
    -H "Authorization: Bearer $ANTHROPIC_API_KEY"
```